Check the installed release before fixing a wrong domain or ID on certain Claude Enterprise MCP tunnels. Below 3.0.0, the correction steps don't apply to them, which leaves two options: upgrade from research preview, or get in touch with your Anthropic account team. To tell whether a tunnel falls under this limit, look at its page in claude.ai. A missing **Connect tokens** section, a **Beta** badge or a **Beta token** each identify a research preview tunnel.